`office_metrics` breaks out a user's Office Agent activity by Office product on rows of the Claude API's beta List User Activity endpoint (`GET /v1/organizations/analytics/users`), which requires a Claude Enterprise plan and a `read:analytics` key. The example response shows four child objects: `excel`, `outlook`, `powerpoint` and `word`. Each holds the same six fields, shown here for `excel`:

```json
"excel": {
  "connectors_used_count": 0,
  "distinct_connectors_used_count": 0,
  "distinct_session_count": 0,
  "distinct_skills_used_count": 0,
  "message_count": 0,
  "skills_used_count": 0
}
```